**What does `media_type: 9` mean in the Zoom RTMS handshake? I can't match it to any single kind of media.**

It stands for two kinds at once. In the low-level RTMS connection example in the Zoom plugin (Anthropic's knowledge-work-plugins repository), `media_type` values are flags that get combined. AUDIO is 1 and TRANSCRIPT is 8, so 9 asks for audio and transcript together:

```javascript
media_type: 9  // AUDIO(1) | TRANSCRIPT(8)
```

This field sits in the handshake request, `msg_type: 1`, that the example sends when the signaling WebSocket opens.